**Q: My CITE-seq protein data went through Seurat with CLR normalization. That's already cleaned up, so it should be good to feed straight into totalVI, shouldn't it?**

No. totalVI, the scvi-tools model in question, requires raw integer counts for protein data. Seurat's `NormalizeData(normalization.method = "CLR")` transforms the raw ADT counts, which are the protein counts in a CITE-seq dataset, so its output is not the input totalVI needs. The scvi-tools troubleshooting guide in Anthropic's bio-research plugin lists three symptoms of CLR-normalized protein data: the protein values are not integers, the protein values contain negative numbers, and model training produces poor results. When importing from Seurat, the guide says to use the raw counts rather than the normalized version.